A bakery franchise group gave each region its own email domain, and only the head-office domain is verified for its parent organization. A developer sees email-link sign-ins for the regions dry up and wonders about two things: whether the old entries need a hurried backup, and how to get new ones.

Both questions trace to November 13, 2026, when the Compliance API Activity Feed began recording account activities (such as sign-outs, account deletions, and sign-ins by email link or social login) only for members on verified domains.

The old entries were safe, because activities recorded before the change stayed in the feed. To record these activities for members on the regional domains, the organization verifies those domains. Verifying a domain can affect SSO, so the developer should review the effect with whoever runs single sign-on first.